**If someone compromises one of our systems, what stops them from quietly editing the agent logs?**

Immutable audit trails with integrity verification. In Anthropic's guide "Zero Trust for AI agents," this is the Enterprise tier of action logging, and its purpose is to prevent unauthorized changes to the record. The guide lists three measures. Logs are written to append-only storage. Their integrity is checked through cryptographic verification. Copies are replicated to prevent tampering at a single point. Immutability is what separates this tier from Foundation, which calls for comprehensive timestamped logs of tool invocations, data access and external communications.